**Compaction**

Compaction is a context-management strategy for long-running conversations, available in a first-party version in Anthropic's API. It takes a conversation that is nearing the context window limit, summarizes its contents, and reinitiates with that summary. The summary is a high-fidelity distillation of what the window held, which lets the agent continue with minimal performance degradation.